Exit code 2 together with this stderr message means that a Bun older than 1.4 was given `--ca-fd`, the flag that supplies the TLS-termination CA:

```
srt proxy: tlsTerminate needs Node, or Bun 1.4 or later (this is Bun <version>)
```

Such a Bun cannot terminate TLS in-process or take a handed listening socket. With no `--ca-fd` and a loopback `--listen`, it serves plain HTTP only, and each CONNECT is refused. The message comes from `srt-proxy` in Anthropic's Sandbox Runtime (srt), whose floors are Node 22.12, Bun 1.4, and Bun 1.4.4 when `--parent-proxy` is used.